Prompt caching, cache pre-warming, message threads and smaller inputs are input-side levers for a faster first token on the Claude API. Sending fewer input tokens trims each call. Prompt caching stops a static prefix from being reprocessed, and pre-warming the cache suits bursty traffic. Message threads avoid resending the conversation and are recommended for long or image-heavy conversations. The measure these improve is time to first token (TTFT), the wait before any response appears.